**Q: Which genes should I look at to label immune cell types in my CITE-seq clusters after totalVI?**

The totalVI reference in the scvi-tools skill of Anthropic's Bio-Research plugin annotates CITE-seq cell types with both RNA markers and protein markers. On the RNA side, it lists CD3D and CD3E for T cells, CD4 for CD4 T cells, CD8A and CD8B for CD8 T cells, CD19 and MS4A1 for B cells, and CD14 and LYZ for monocytes. In code they form a dictionary:

```python
rna_markers = {
    'T cells': ['CD3D', 'CD3E'],
    'CD4 T': ['CD4'],
    'CD8 T': ['CD8A', 'CD8B'],
    'B cells': ['CD19', 'MS4A1'],
    'Monocytes': ['CD14', 'LYZ']
}
```

These genes are read together with the denoised protein signal per cluster.